The seat default limit in Claude Enterprise is the spend limit a member has before any group cap or per-member override has been set. It is configured under Spending defaults. In the arrangement of spend caps it sits beneath the group caps, which are the per-member limits that members inherit from their group, and a per-member override is a limit set individually for one member.